A finance controller is reviewing a budget request for an AI coding assistant and asks what another company actually reported after trying one. Anthropic's case study on Medgate, a European telemedicine provider, lists four results from the pilot phase of its Claude Code deployment. Test case development was up to 80% faster. Delivery time fell by 50-99% for some development features. Bugs were resolved 90% faster through automated root cause analysis. Code quality improved by 50% with AI-enhanced reviews of pull requests (PRs). The controller should carry the qualifiers into any summary: the 80% figure is listed as "up to," the delivery range applies to some features only, and all four numbers come from a three-month pilot with four teams and approximately 15 engineers.